# Troubleshooting: running the SubQuestionQueryEngine notebook

When a Python notebook that uses LlamaIndex with Claude does not behave like the Claude Cookbook recipe "SubQuestionQueryEngine" (published March 1, 2024), compare it with the recipe on these four points.

### An import fails

Installing `llama-index` is only one of three steps. The recipe also installs the Anthropic and Hugging Face integration packages:

```python
%pip install llama-index
%pip install llama-index-llms-anthropic
%pip install llama-index-embeddings-huggingface
```

### Claude has no API key

The recipe creates its LLM as `Anthropic(model="claude-opus-5-5")` (Claude Opus 5.5) with no key argument. The key is supplied beforehand through the `ANTHROPIC_API_KEY` environment variable:

```python
import os
os.environ["ANTHROPIC_API_KEY"] = "YOUR Claude API KEY"
```

### Async queries clash with Jupyter's event loop

Jupyter runs an event loop behind the scenes. Starting another one for async queries produces nested event loops, which are normally disallowed. The `nest_asyncio` library permits the nesting:

```python
import nest_asyncio
nest_asyncio.apply()
```

These two lines are necessary only in a Jupyter notebook.

### The answer text is not where you expect

The recipe's queries use `aquery`, which is asynchronous and is called with `await`. The answer text is in the `response` attribute of the returned object. This holds for a single-document query engine and for the `SubQuestionQueryEngine`, which splits a query across documents:

```python
response = await sub_question_query_engine.aquery(
    "Compare revenue growth of Uber and Lyft from 2020 to 2021"
)
print(response.response)
```